A junior associate has just read a report on California's treatment of executive non-compete agreements. Her client also operates in Texas, so she asks Claude how Texas law differs for the same period. She hopes she does not have to begin from nothing.

The `cocounsel-legal:deep-research` skill, which runs Westlaw Deep Research in the CoCounsel Legal plugin, has a rule for this case. When a user asks a follow-up question on the same topic, it tells Claude to use `follow_up_deep_research` with the same `conversation_id` rather than start a fresh research session. The `conversation_id` is the identifier returned when the original research began, which Claude saves for subsequent calls and does not show to the user. The rule's condition is that the question concerns the same topic. CoCounsel Legal's README lists follow-up questions in the same conversation, without restarting research, among its features.